Watching a Claude Managed Agents session as it runs, messaging it, interrupting it, or approving and rejecting its waiting tool calls can all be done from a terminal. Scripts have no real terminal, so they rely on `ant beta:sessions:events stream` and `send` for their access. A person at a terminal with `ant` 1.32.0 or newer uses `ant beta:sessions connect <session_id>`, and the `--web` flag on that command swaps the terminal view for the Console session viewer, served from a local server.